**`reuse` also keeps earlier authors counting**

In Claude Approvals, a rule's `seats` value is the number of accounts it requires, and a pull request's author can count as one without approving. A `reuse` key that keeps approvals extends this: an author who counted that way at an earlier commit can continue to count. Two of them are enough to meet `seats: 2` although nobody approved. Excluding authors in the rule's verdict, and in its overrides as well, prevents it:

```yaml
# in .claude/approvals.yml, inside a verdict
seats: [{ count: 2, from: [humans, "!pr/authors"] }]
```